**A 10-minute prep document**

Ten minutes is the reading time Anthropic gives for a single prep document that gathers a client's record, open items, portfolio and plan snapshot from an advisor's connected systems. In Anthropic's example, Wealthbox supplies the record and open tasks, Addepar the performance and MoneyGuide the plan snapshot:

```
/pre-meeting the Ostrelbys, Q3 check-in, tomorrow at 10am. Pull their record and open tasks from Wealthbox, performance from Addepar and the plan snapshot from MoneyGuide.
```

The `/pre-meeting` command shown there is used in the Claude for Financial Advisors plugin.